Tomás has two weeks to show his game studio's leadership that a desktop Claude app can run through their LiteLLM server. He doesn't want to prepare every laptop or involve the identity team for a trial.

A static API key is the credential for this case in Claude Desktop on third-party (3P). It suits a proof of concept, and it also suits a gateway that already issues per-team keys. Tomás generates the key in the gateway itself, and the devices need no preparation. To hand it out, he distributes it in the managed profile as `inferenceGatewayApiKey`, and the app sends it to the gateway as its credential.

The key is a long-lived secret that sits in that profile. A static key also means the gateway's optional `GET /api/oauth/usage` endpoint, which shows users their own limits, isn't used.